"Least agency" is a term coined by OWASP that extends least privilege to agentic applications. Least privilege constrains what users and systems can access. Least agency goes further, restricting what each agent tool can do, how often, and where. Anthropic's guide "Zero Trust for AI Agents" includes it among the new terms required to extend cybersecurity to agentic systems.